`name` and `description` on a `memory_store` resource of a Claude Managed Agents session on Amazon Bedrock (beta) are copied from the attached memory store when the session is created. `name` is the store's display name at that moment, and `description` is its description at that moment. When the store has no description, the resource's `description` is an empty string.